**Custom tools and the `user.custom_tool_result` reply over cURL**

A custom tool (`"type": "custom"` in an agent's `tools`) is executed by the developer's code in Claude Managed Agents. After the agent calls it and the call is allowed, the client runs the tool and posts a `user.custom_tool_result` event with `custom_tool_use_id` and a `content` array. Below, `HEADERS` is a bash array of the `Content-Type`, `x-api-key`, `anthropic-version: 2026-10-21` and `anthropic-beta: managed-agents-2026-04-01` headers.

```bash
curl -X POST https://api.anthropic.com/v1/sessions/$SESSION_ID/events \
  "${HEADERS[@]}" \
  -d '{
    "events": [
      {
        "type": "user.custom_tool_result",
        "custom_tool_use_id": "sevt_abc123",
        "content": [{ "type": "text", "text": "No linting errors found." }]
      }
    ]
  }'
```